**Holding back a custom tool when no decision is shown**

Sometimes a Managed Agents custom tool call reaches the client with no permission decision attached, and such a call may already have been refused by the server. The correct response in the beta Claude API is to hold off and watch for `session.status_idle`, the event that says the agent has paused. Execution goes ahead only after that event's `stop_reason.event_ids` contains the id of the call, however long the wait, and the tool stays unrun if the id never appears. This case is a `BetaManagedAgentsAgentCustomToolUseEvent` in which `evaluated_permission` is absent.